**Spawn reasons in Claude Code self-hosted environments**

A self-hosted environment runs Claude Code cloud sessions on your own infrastructure, executed by runner processes that you deploy. The feature is in public beta on Team and Enterprise plans. With on-demand runners, an orchestrator process receives spawn requests from Anthropic and runs your `spawn-runner` hook, which starts a runner.

One session can produce several spawn requests, and the hook is told why each was sent. The reason arrives in the `CLAUDE_RUNNER_SPAWN_REASON` environment variable, provided the orchestrator runs Claude Code v2.1.318 or later. Logging it beside `CLAUDE_RUNNER_SESSION_UUID` records why the hook ran and for which session.

Nine values exist: `session_created`, `no_runner_registered`, `hook_failed`, `runner_lost`, `runner_reported_failure`, `resumed`, `requeued`, `server_retry` and `prewarm`. A value is not a history. It names only the last cause that Anthropic recorded for the session.

Some values describe ordinary operation and call for no investigation. `resumed` appears when a paused session needs a runner again. A typical case is a session that its runner released under `--release-idle-session-min` and that later received a new message. `prewarm` marks a pre-warming request, which has no session yet.

`server_retry` is harmless in isolation. It means that Anthropic gave up on the previous request, or on starting the session on its runner, and is trying again. The hook did not fail. A single occurrence can be ignored. When the value keeps appearing, whether on one session or across many, report it to your Anthropic account team.